**`provider_config` for Amazon S3**

`provider_config` identifies your bucket in an Admin API request that registers External Storage, Anthropic's record of a customer-owned storage bucket for Enterprise Frontier Safeguards (beta). The Amazon S3 form has four fields: `type`, which is `aws`; `account_id`, the 12-digit ID of the AWS account that owns the bucket; `bucket_name`; and `region`.

```json
{
  "type": "aws",
  "account_id": "111122223333",
  "bucket_name": "acme-claude-retention",
  "region": "us-east-1"
}
```